An alert fires in a sailing route-planner whenever one call uploads a large slice of the job's token allowance. It goes off late in nearly every run of the `claude-sonnet-5-6` agent, after several forecast lookups have accumulated in the conversation.

The alert compares two different quantities. The allowance is a task budget, Claude's advisory token countdown for an agentic loop (beta on the Claude API, header `task-budgets-2026-03-13`), and a request's payload can be far larger than its charge. Anthropic's worked example gives the figures:

| Request | Input tokens sent | Counted against budget |
| --- | --- | --- |
| 2 | about 7,800 | 6,800 |
| 3 | about 13,000 | 7,200 |

Request 3 carries the full history plus a second tool result, yet only the 1,200-token result and 6,000 tokens of new text count. Instead of mirroring the countdown client-side, set a generous `total` in `output_config.task_budget` and let the model pace itself.